**Q: Fetch one memory by ID, Amazon Bedrock. Which endpoint?**

Use Retrieve a Memory, a GET request in the Memories (Amazon Bedrock) beta API:

```
GET /anthropic/v1/memory_stores/{memory_store_id}/memories/{memory_id}
```

The path takes two identifiers: `{memory_store_id}` for the memory store and `{memory_id}` for the single memory being retrieved. Dropping the final `/{memory_id}` segment turns the request into List Memories, which is a GET to `/anthropic/v1/memory_stores/{memory_store_id}/memories` and lists the memories in the store instead of retrieving one.